# Pre-Launch Checklist for an Application That Stores User Files with Claude

Run through these items before shipping a product built on the Claude Files API, which stores uploads and identifies each by a `file_id`.

- [ ] **No `file_id` arrives from outside.** Search request handlers for IDs read from forms, query strings or other untrusted input. An ID supplied by a user would let that person read content uploaded by someone else, so such values must never be accepted.
- [ ] **Ownership lives in your application.** File IDs are server-side references, and your own code keeps the mapping from users to their files.
- [ ] **Files that must stay separate are out of the Default Workspace.** All service accounts can use it, as can all users whose organization role allows API access, in addition to their assigned workspaces. Put such files in a dedicated workspace.
- [ ] **Keys match the workspace.** Access separated files only with keys scoped to the workspace that holds them.
- [ ] **Cloud IAM has been reviewed, where it applies.** On Claude Platform on AWS, an IAM policy can grant or deny access by naming a workspace. On Claude Models on Google Cloud (Anthropic managed), an IAM role covers all workspaces in the project, and those workspaces place no limit on who reads, uses or manages their resources. Settle this before counting on workspaces to keep tenants apart.
- [ ] **Cleanup is planned.** The Files API is not eligible for zero data retention (ZDR). A file remains until it is explicitly deleted or its configured expiration arrives.